Whether a project is written in Kotlin, PHP, Java, Swift, Ruby, Rust, Go, C#, Python or TypeScript, it has an official library for building Model Context Protocol (MCP) servers and clients. Those ten languages make up the set of official MCP SDKs in the 2026-07-28 version of the MCP documentation. A Go service or a Swift app, for example, can be built against MCP in its own language with the matching official SDK.